Can a Compose file hold extra services and still support an uninterrupted change to a Claude Enterprise MCP tunnel? It can't. One additional service in `docker-compose.yaml` sends the install to the ordinary deployment, which has a gap in new requests. The no-gap method on a single Docker Compose host, where old and new projects briefly run together, accepts three service names only: `tunnel-client`, `mcp-proxy` and `setup`. Meeting this rule satisfies one of four conditions. The others cover forbidden settings in the file, the tunnel client limit and the Docker network that the MCP servers use.